# Connector Requests on the Claude Platform

When members of an organization ask for a directory connector, the organization has a Connector Request for that connector. The beta Connector Requests API on the Claude platform lets the organization list these requests, retrieve one of them, and approve or deny it. Every endpoint sits under the path `/v1/organizations/connector_requests`, and an individual request is addressed by the `directory_connector_id` of the connector that it concerns.

## Reading requests

Two endpoints return Connector Requests themselves:

```
GET /v1/organizations/connector_requests
GET /v1/organizations/connector_requests/{directory_connector_id}
```

The first, List Connector Requests, covers the organization's requests as a collection. Its order follows the time of asking, and the most recently requested come first. The second, Get Connector Request, is narrower. It takes the identifier of one directory connector in the path and retrieves the organization's Connector Request for that connector alone.

## Status

The type `BetaConnectorRequestStatus` describes where a Connector Request stands. It has three possible values:

```
BetaConnectorRequestStatus = "approved" or "denied" or "pending"
```

Two of these values, `"approved"` and `"denied"`, match the two decisions that the API lets an organization make, and `"pending"` is the third. A program that reads the status of a Connector Request therefore has three cases to handle.